**Single sign-on for self-hosted Claude Managed Agents**

Single sign-on is an optional feature that exists only on a self-hosted Claude Managed Agents server. With it, the server accepts tokens issued by your OpenID Connect identity provider and assigns roles according to group. Setting it up doesn't retire the server API key, which keeps working.